Comparing meeting-related Claude work across several months, a chief of staff notices that the early months show little under the meetings value, and she wonders whether the older work was lost.

The Claude API's beta Analytics API explains the gap. In `BetaAnalyticsProductFilter`, the type that lists product surfaces, `claude_meetings` is work that Claude Meetings runs for the organization rather than for a user account. Not all such work appears under that value. Some of it is reported under `claude_code` instead, and this includes work from before the organization's reports began to show `claude_meetings`.

A filter on `claude_meetings` alone can therefore leave out organization-level Claude Meetings work. For the earlier months, she should look under `claude_code`, where work from before `claude_meetings` appeared in her reports is recorded.